A woman who sells handmade candles on Etsy spends her mornings working out which parcels are most urgent, copying details onto packing slips and replying to buyers about delivery. She wants to handle that work in a conversation with Claude.

Order Management for Etsy, a plugin listed in the Claude marketplace on claude.com, covers these jobs. It lets an Etsy seller manage orders in chat: see what to ship first, make a packing list, check personalization before making the item, add tracking numbers, and answer "where is my order" questions. She also worries that a wrong tracking number could go out unseen. According to the plugin's listing, the seller approves every tracking number before it is sent. She can get the plugin through the "Add to Claude" link on its marketplace page.